**`BetaScreenshotResult` and `BetaComputerCursorPositionResult`**

`BetaScreenshotResult` is the return type of both `screenshot` and `zoom` in a driver for the beta computer toolset of the Claude Python and TypeScript SDKs; it reaches Claude as a single image block. `BetaComputerCursorPositionResult` is what `cursor_position` returns, and it reaches Claude as text in the form `X={x},Y={y}`. These TypeScript methods belong to a driver class, where `this.display` is your own desktop-control object.

```typescript
protected override async screenshot(
  ctx: BetaToolsetCallContext,
  input: BetaComputerScreenshotInput
): Promise<BetaScreenshotResult> {
  return { data: await this.display.pngBase64(), mediaType: "image/png" };
}

protected override async cursor_position(
  ctx: BetaToolsetCallContext,
  input: BetaComputerCursorPositionInput
): Promise<BetaComputerCursorPositionResult> {
  const { x, y } = await this.display.cursor();
  return { x, y };
}
```